`matter-briefing` is a skill in the litigation-legal plugin, also called the Litigation Counsel plugin, in Anthropic's claude-for-legal GitHub repository. It produces a deep briefing on a single litigation matter, meant to be ready before a GC update or a call with outside counsel. The briefing covers five things: the matter's current posture, what has changed, the next deadline, the open questions, and a risk re-assessment check that asks whether the recorded risk rating still reflects reality.